Extending a Claude Managed Agents (beta) agent with a capability of your own starts with describing it: a name, what it does and the input it needs. For a test runner, the description is "Run the test suite" and the one mandatory input is a string holding the path to a test file. That description is registered as a `tools` entry of `type: "custom"`, here with the `auto` permission policy, in the TypeScript SDK:

```typescript
const agent = await client.beta.agents.create({
  name: "Code Reviewer",
  model: "claude-opus-5-6",
  tools: [{
    type: "custom",
    name: "run_tests",
    description: "Run the test suite",
    input_schema: {
      type: "object",
      properties: { test_path: { type: "string", description: "Path to test file" } },
      required: ["test_path"],
    },
    permission_policy: { type: "auto" },
  }],
});
```